An intern wrote a new helper for Claude Code and saved it in `.claude/agents/`, but Claude never uses it. The file is meant to define a custom subagent, and it begins like this:

```markdown
# Accessibility helper
---
name: a11y-checker
description: Checks pages for accessibility issues
---
```

The heading is the problem. When the opening `---` isn't the file's first line, Claude Code reads the file as having no frontmatter, treats it as documentation, and skips it. Deleting or moving the heading so that `---` is line one fixes it.

A file whose frontmatter has no `name` is skipped as well, because Claude Code takes it for documentation kept beside the agents. Both rules apply in project, user, and managed `agents` directories, and in one under a directory added with `--add-dir`.